Last-touch and first-touch attribution are two ways of assigning credit for a conversion described in the performance-report skill of Anthropic's marketing plugin. Last touch gives 100% of the credit to the last interaction before conversion; it is best for understanding final conversion triggers but ignores awareness and nurture. First touch gives 100% of the credit to the first interaction; it is best for understanding top-of-funnel effectiveness but ignores nurture and conversion drivers.